People and bots are written differently in a Claude Approvals policy condition. To compare `pr/opened_by` with Dependabot, use the `bot:` prefix and leave the name unquoted. To compare it with a person's login such as `ana-acme`, add single quotes around the login.

```
"pr/opened_by = bot:dependabot"
"pr/opened_by = 'ana-acme'"
```

Claude Approvals is the check that reports who has yet to approve a GitHub pull request. These two forms are the fix for its refusal that begins "a login goes in single quotes inside a condition".